Export `ANTHROPIC_ENVIRONMENT_ID` and `ANTHROPIC_ENVIRONMENT_KEY` on the worker host for self-hosted Claude Managed Agents (beta). The ID selects the environment whose queue the worker serves, and the key authenticates the worker to that queue. The `ant` CLI accepts the same values as flags:

```bash
ant beta:worker poll --environment-id "<environment-id>" --environment-key "<environment-key>"
```

When the poller runs with an `--on-work` script, which it calls for each claimed work item, it passes both variables to the script.